An energy company's reporting script fetches one Claude Enterprise project's cloud sessions, then drops any row whose product label isn't `claude_projects`. Weekly scheduled runs and work migrated from an older project disappear from the report.

The extra check causes the loss. On the Compliance API's remote session list, `GET /v1/compliance/apps/sessions/remote`, the `project_ids[]` filter selects projects in the new projects experience, and its results include more than conversations:

* It returns scheduled task runs that take place in the project conversation or a thread.
* It can return runs that have their own session, if they started on or after November 24, 2026.
* It returns most sessions that moved in from a classic project.

Own-session runs and moved-in sessions keep their own `product_surface`, the field naming the product that created the session. That can be `cowork_remote`, or `null` for a Claude Code scheduled task run. The script should keep those rows and accept `null`.